Automation does not imply agent ownership in the Claude Enterprise Compliance API. Say an employee sets up a recurring job in Cowork, and it runs in the cloud. A remote session list filtered to that employee with `user_ids[]` includes the sessions where those runs took place. Each shows the employee in `user`, with `null` in both `agent_id` and `started_by_user`. The cause is an ownership rule: the session of a Cowork scheduled task run has the same owner as the task.